**My teammate says Claude Platform on AWS has its own separate rate limit scheme but otherwise matches the Claude API, fast mode included. True?**

Your teammate has both points backwards. The rate limits documented for the Claude API also apply to Claude Platform on AWS. What differs there is billing and the way limits are managed, so look up the platform's own rate limit and quota details for those parts.

Fast mode, on the other hand, is not available on Claude Platform on AWS. Any design that depends on fast mode can't use it on that platform. One visible quirk of the AWS setup: the Claude Console's Rate limits page shows **Custom tier** for every organization there, regardless of its usage tier.